**Q: One of my guys forgot to clock out Tuesday. He always leaves at the same time, so Claude will just plug that in for payroll, right?**

No. The payroll-prep skill in Anthropic's small-business plugin gives Claude a firm instruction on this: "Never fill a missing punch with an assumed time." A punch is a recorded clock-in or clock-out. When a shift has a clock-in but no clock-out, the skill treats its hours as unknown, and unknown hours are what Claude reports. Your employee's Tuesday shift would be raised to you as a flag with his name and the date, however regular his habits are. The real time has to come from you.